A credential intended for a single Slack channel can end up switched on across all of Slack if it is entered in the wrong place. This happens in Claude Tag when it is the first credential for its service and an admin saves it on the **Claude's connectors** tab, because saving turns it on Slack-wide immediately. Avoiding the exposure means never starting there: the channel's own page, or a bundle applied solely to that channel, keeps other channels out from the beginning.